**What is this `actor` thing on Claude Academy enrollments? Can I just read `actor.user_id` on every record?**

`actor` says who the enrollment belongs to. For a member of your organization, the Admin API returns:

```json
"actor": {
  "type": "user_actor",
  "user_id": "user_01J3K4L5M6N7P8",
  "email_address": "sam@example.com"
}
```

Check `actor.type` before reading further. `user_id` and `email_address` exist only for `user_actor`, and Anthropic can add other actor types. `user_id` is the member's user ID, the same one that List members returns, so you can match the two lists on it. `email_address` is the member's verified email address, or `null` if they have none.